**How do I get current figures into a chart in a Claude doc?**

Ask Claude for a refresh. In Claude Docs, the rich-text documents you write with Claude on paid plans, embedded charts never update by themselves, so the latest numbers arrive only on request. Tell Claude to pull fresh data from your connected tools and update the chart, for example:

> "Pull fresh data from my connected tools and update the sales chart in this doc."

The refreshed chart is a new snapshot, which means it will go stale again as the underlying data changes. Repeat the request whenever you need the figures to be current, such as right before you share the doc with your team.